**Should my response type for a Claude Managed Agents agent treat `effort` as a string, since that's what I send?**

Type it as an object. The request can use the string form in the `model` field:

```json
{"id": "claude-opus-5-6", "effort": "high"}
```

The create or update response returns the same level in object form:

```json
{"type": "high"}
```

Your response type needs room for more than you sent, too. Managed Agents fills in the `model` fields that the request left out and shows their default values, so the returned `model` can contain fields your payload never included. Requests accept `effort` as either a string or an object, so the request type can be looser than the response type.